Reading the domain entry is the way to get the current text of its path patterns in Claude Tag. The Activity Feed can't supply that text: `ccr_agent_proxy_rule_created` and `ccr_agent_proxy_rule_updated` include only the number of patterns, as `path_pattern_count`, and a comparison of two events doesn't show a text edit. A domain entry belongs to a Claude Tag Bundle, which event names call a proxy profile. The Claude Tag API is in beta and is offered to Claude Enterprise organizations only.